**Q: My mental model is that an Agent Skill is a big prompt the Claude API pastes in before my message. Right?**

Not quite. When a Messages API request to a supported model such as `claude-opus-5-6` lists Agent Skills in its `container` parameter, the system prompt receives only each Skill's metadata, meaning its name and description. The Skill's files are copied into the code execution container, and `claude-opus-5-6` loads the complete instructions only when they are needed for the request.

So the model starts from the short name and description and doesn't read the full instructions up front. That isn't a reason to attach every Skill you have: including unused Skills still impacts performance, so list the ones the task calls for.